**Does our Claude Platform IP allowlist also lock down the network traffic of our Claude Managed Agents?**

No. The IP allowlist (beta) in a Claude Platform organization governs your calls to Claude Managed Agents, and it stops there. Requests to the Agents, Sessions, Environments, Vaults, and Memory stores endpoints are checked against your IP ranges, whether they authenticate with an API key or a Workload Identity Federation token. A call to the Sessions endpoint from an unlisted address, for instance, is rejected.

The agents themselves fall outside the allowlist, and so does all networking in the Claude Managed Agents runtime. Don't count on this list to restrict what a running agent connects to.